A bank in a country whose regulations require account records to stay in its own data centers could still use Claude for fraud prevention or anti-money laundering investigations, including ones that correlate sensitive financial activity across millions of transactions. Anthropic gives this as a hypothetical case. What makes it possible is inference that runs wholly inside the customer's data center, which keeps prompts and outputs on premises by default, as provided by Claude via AWS AI Factories.